The librarian of a city orchestra relies on a C# agent that checks part assignments across a whole season of programs. Conversations grow very large, and the developer fears that keeping them in bounds means abandoning the SDK's tool runner and writing the loop by hand.

The tool runner can stay. Server-side compaction at a token threshold, which condenses the conversation on Anthropic's servers, works together with it. The developer passes the `compact_20260112` edit in the request's `context_management` parameter. This takes the place of client-side `compaction_control`, the SDK-side summarizing option that the C# tool runner does not support. The same recipe applies to the tool runners of the Go, Java and PHP SDKs and to Python, whose runner lacks `compaction_control` in v1.0 and later. For most use cases, server-side compaction is the primary strategy for long-running conversations anyway.